`auto_raise` in a List Effective Spend Limits row describes an automatic raise of a spend limit. It is `null` except when the row's `source` field is the member's own per-user limit (type `user`) and that limit has an automatic raise. A non-null value contains `expires_at`, `reverts_to` and `spend_limit_increase_request_id`, the last being the tagged ID (`slir_...`) of the increase request whose automatic approval set the limit. This Claude API endpoint supports Claude Enterprise organizations only.